An org-level spend limit on usage credits, such as $10,000, stays in place through the Claude Enterprise migration from Standard and Premium seats to usage-based seats. Its scope widens, however: after migration it applies to all consumption, not only usage credits. When the limit is hit, all users lose access, so it acts as a hard ceiling. Admins may want to increase it before migrating, especially if it was set to a low cap.